**What comes back after removing a service account from a workspace**

After a successful call to the Claude API's Delete Service Account Workspace Member endpoint, the response repeats the two IDs from the request: the tagged workspace ID (`wrkspc_...`) in `workspace_id` and the tagged service account ID (`svac_...`) in `service_account_id`. Because the IDs only reflect the request, they do not confirm a change, and a delete on an implicit default-workspace membership is a no-op. The third field, `type`, is set to `"service_account_workspace_member_deleted"`.